Clicking **I've granted access** tells Anthropic's Verification Portal that the verification access setup in your cloud account has finished. It also marks the point from which the portal saves your linking attempt. The saved attempt exists only in the browser you were using.